**A support team expects caching to make short chats faster**

Priya runs a chat agent that resolves most requests in three or four Claude API calls. Each call resends the same tools, instructions and history, and she hopes that storing them will shorten the wait.

Prompt caching fits, because it stores the repeated start of the prompt (the prefix) so later calls skip reprocessing it. On short tasks the gain is mostly cost. In the Claude Cookbook's latency eval (November 2, 2026), caching on Opus 5.5 at medium effort cut cost per task by 85%, from about $0.25 to about $0.04. Accuracy went from 99.0% to 98.4%, p90 time to first token from 0.70s to 0.69s, and p50 time to last token from 6.1s to 6.2s, none of it significant. Those tasks averaged 3.5 calls on prompts of about 17,000 tokens, leaving little prefix to skip.